`/autocompact 1M`, run inside a Claude Code cloud session, gives that session the full 1M auto-compact window on a native 1M model. Two other routes exist. For later sessions on one repository, commit a per-model entry to its `.claude/settings.json`:

```json
{
  "modelSettings": {
    "claude-opus-5-5": { "autoCompactWindow": 1000000 }
  }
}
```

To cover every model, add `CLAUDE_CODE_AUTO_COMPACT_WINDOW=1000000` to the cloud environment's variables. A project's threads keep their own window.